Suppose an attacker uses a stolen token to register their own certificate authority (CA) on a Claude Enterprise MCP tunnel, and the organization then revokes the token. Anthropic still trusts the attacker's CA, because token revocation doesn't remove what the token already added. Ending that trust takes a separate action: an Owner (Owner or Primary Owner) must revoke the CA.